A paralegal-turned-developer is building an assistant that reads eight long reports and writes one synthesis. She has been chopping the reports into fragments by hand, assuming that the whole pile cannot fit into one conversation.

Her model choice may make that step unnecessary. The context window is the number of tokens a model can take in for a request, and both Claude Sonnet 4.6 and Claude Opus 4.6 offer a window of 1M tokens, according to the Claude Cookbook context engineering notebook published March 20, 2026. In that notebook, a research agent on a 1M-token window read eight documents of about 40K tokens each and peaked at 335,279 tokens without hitting a wall.

Fitting is not the whole story. The notebook also describes context rot: as the token count in the window grows, accurate recall from that context declines, even before the hard limit.